**Making pasted text display safely in an exported cell**

To have `=SUM(A1:A10)` appear as plain text without running, a single quote goes in front of it, giving `'=SUM(A1:A10)`. CSV files need more: RFC 4180 quoting for any commas, double quotes or newlines inside a value. Which cells need this depends on where their content came from. Anything drawn from a user paste, a tool result or a document does, whereas Claude's own column headers and calculated values do not. The entity-compliance skill in Anthropic's claude-for-legal corporate-legal plugin sets out these steps as its formula injection defense.